**Get User Profile on Google Cloud (Anthropic managed)**

Get User Profile, the beta endpoint that retrieves a Claude user profile by ID, is called on Google Cloud (Anthropic managed) through `claude.googleapis.com`. The URL names the project, the `global` location and `claudeOrganization/invoke` before the `/v1/user_profiles/` path. The `Authorization` header carries a bearer token printed by gcloud, and `anthropic-version` is `2026-10-21`.

```bash
curl https://claude.googleapis.com/v1/projects/$ANTHROPIC_GOOGLE_CLOUD_PROJECT/locations/global/claudeOrganization/invoke/v1/user_profiles/$USER_PROFILE_ID \
    -H 'anthropic-version: 2026-10-21' \
    -H "Authorization: Bearer $(gcloud auth application-default print-access-token)"
```